**I'm sending my key as a Bearer token like I do for other APIs, and the Claude for Government Analytics API returns 401 `x-api-key header is required`. The key is brand new. What's wrong?**

The key is in the wrong header. The Analytics API reads it from `x-api-key` and doesn't read a key sent as `Authorization: Bearer`. If your client or SDK sends only Bearer, set the header yourself. The `anthropic-beta` header is also needed while the API is in beta:

```http
x-api-key: <your-admin-api-key>
anthropic-beta: analytics-usage-cost-2026-08-24
```

A different 401 message, `invalid or revoked admin API key`, points to the key itself. Check it, or create a new one. Deactivating an organization revokes its keys, which is one way a working key stops working.